**Getting Claude Sonnet 5.6 to stop using a tool mid-conversation**

Deleting an entry from the `tools` list of a Messages API request looks like the simple way to retire a tool, but it has two problems on Claude Sonnet 5.6. The deletion is treated as an edit to the running conversation. And a request that goes through without an error is no guarantee, since the model may still issue calls to the missing tool. The mechanism to use for this is the beta `tool_removal` block.